**For Git hosts I had to list every subdomain separately on self-hosted Claude Managed Agents. Same drill for the domains agents can read on the web?**

No, the web allowlist behaves differently. An entry in `web_tools.allowed_domains` (`CMA_WEB_TOOLS__ALLOWED_DOMAINS`) covers its subdomains, so `example.com` also admits `docs.example.com`. The listed domains become the only ones that agents can read through `web_search` and `web_fetch`.

The alternative is `web_tools.blocked_domains` (`CMA_WEB_TOOLS__BLOCKED_DOMAINS`), which names domains that no agent can read through those tools. Choose one of the two lists; they aren't to be set together. Neither has a default, and setting either one makes `web_tools.enabled` default to `true`.